Artifact watching in Claude Code was improved in version 2.1.299 on October 14, 2026. The release raised the number of published artifacts that a local session can watch at the same time to 25. The earlier maximum had been 10, and the change was reported for local sessions.